**A colleague says an extra Claude call on every search is never worth paying for. Should I drop the idea of re-ranking?**

"Never" is too strong. The costs your colleague has in mind are real: re-ranking, where Claude reorders the merged results of a hybrid vector and BM25 search, means waiting for an additional LLM call and making an LLM API call on each search. For many applications, though, the improvement in accuracy justifies that added latency and cost. The case is strongest when precise retrieval is critical for your use case. To decide, consider how much it matters that the most relevant document comes first in your application, and weigh that against the extra wait and the API call per search.